**Wrong install or bad files? Diagnosing a renewal that didn't load**

A renewed server certificate that doesn't load on an MCP tunnel in Claude Enterprise may have gone to the wrong place, or the files may need correcting. Suspect the destination when the `mcp-proxy` log shows no failure and no `TLS certificate reloaded`, unless `mv` or `install` replaced the files on Docker Compose; verify that this install received them. Fix the files themselves when the proxy remains on the old certificate, which the log signals with `reload cert failed` and no later reload.